After a merger, a meal-kit company has one team on AWS, another on Google Cloud, and a third that would prefer a hosted Terraform service. All three manage Claude Platform resources as code, and they are arguing about where Terraform's record of those resources should be kept.

Each preference has a matching option. Example remote backends for the state of the Anthropic Terraform provider (`anthropics/anthropic`) are:

- S3 with a KMS key and least-privilege IAM
- GCS with a customer-managed key
- HCP Terraform

Choosing the product doesn't finish the work. Whichever backend a team picks should be encrypted, versioned, access-logged and access-controlled, with locking, and set up so that only the pipeline that applies the configuration can read the state. For the AWS team, that means least-privilege IAM that keeps read access with that pipeline.